# Worked Example: Tracing a Beta Session Event Under an Application Span (Anthropic Python SDK)

**Goal.** A Python service sends the message "Summarize the open issues" to an existing session with the beta method `client.beta.sessions.events.send`. The developer wants that call to appear in OpenTelemetry as part of an application operation named `summarize_issues`, with spans printed to the console during development. A span is OpenTelemetry's record of one operation.

**Part 1: somewhere for spans to go.** A tracer provider creates spans, and an exporter outputs them. The provider is registered at the top of the program, because registration must precede the first call to be traced.

```python
from anthropic import Anthropic
from opentelemetry import trace
from opentelemetry.sdk.trace import TracerProvider
from opentelemetry.sdk.trace.export import ConsoleSpanExporter, SimpleSpanProcessor

provider = TracerProvider()
provider.add_span_processor(SimpleSpanProcessor(ConsoleSpanExporter()))
trace.set_tracer_provider(provider)
```

**Part 2: the client.** Since `set_tracer_provider` has run, the default constructor is enough for the SDK to emit spans, and the `open_telemetry` option can be omitted.

```python
client = Anthropic()
```

**Part 3: the application span.** `trace.get_tracer` returns a tracer named for the service. `start_as_current_span` keeps a span active for the `with` block, and the SDK call goes inside that block. The variable `session` refers to a session created earlier.

```python
tracer = trace.get_tracer("my-service")

with tracer.start_as_current_span("summarize_issues"):
    client.beta.sessions.events.send(
        session.id,
        events=[{"type": "user.message", "content": [{"type": "text", "text": "Summarize the open issues"}]}],
    )
```

**Resulting structure.** The `summarize_issues` span is the parent of the span that the SDK creates for the call. That SDK span in turn contains the Claude API span.